**Is `output_config` allowed on a system message that expires after one turn? I figured the setting would just expire along with it.**

It isn't allowed. A turn-scoped system message in the Claude Messages API, meaning one with `clear_at: "next_user_message"` (beta header `mid-conversation-system-clear-at-2026-08-21`), carries text only. Adding `output_config` returns a 400 error such as:

```text
messages.3: output_config is not permitted on a turn-scoped system message (clear_at: 'next_user_message')
```

Send `output_config` in its own `role: "system"` message with `clear_at` left off. Any one-turn wording can still go in a separate turn-scoped message, where it renders until the next user message appears in `messages`.